The Benefits section of the job-post-builder offer letter template, in Anthropic's Small Business plugin, is conditional. It is deleted whole when the employer has named no benefits program. The template explains that a small business with none is common, and that "an unedited paragraph promising one is a promise the owner did not make." If the employer does have a program, the paragraph stays and lists 3–5 key benefits.